A Custom UI app on the Zoom Meeting SDK for Windows needs a manager object and a way to hear about destroy notifications. Its headers come from the `customized_ui/` folder: `zoom_customized_ui.h`, `customized_ui_mgr.h`, `customized_video_container.h` and `customized_share_render.h`. In the partner-built Zoom plugin's example (Anthropic's knowledge-work-plugins repository), the notifications are registered through `SetEvent`, and the manager itself, an `ICustomizedUIMgr`, comes from the global SDK function `CreateCustomizedUIMgr`:

```cpp
// Create the manager (global SDK function)
SDKError err = CreateCustomizedUIMgr(&pCustomUIMgr);

// Register for destroy notifications
pCustomUIMgr->SetEvent(&myUIMgrEventListener);
```